**Ruling out a mistyped domain or a bad certificate**

If the tunnel domain is wrong or the certificate is bad, the connection check for a Claude Enterprise MCP tunnel won't rule that out. Ready pods and `relay authenticated` log lines, which report an accepted connect token, confirm the connection and stop there. To close the gap, an Owner adds the MCP server as a custom connector, a member signs in to it, and that member asks Claude to use one of its tools. That real tool call is the only proof for the domain and the certificate.